Code that gives Claude a set number of tokens to think with is using an older Claude API mechanism. You can recognize it by a `thinking` argument like this one from the Python SDK:

```python
thinking={"type": "enabled", "budget_tokens": 10000}
```

Here `budget_tokens` holds the fixed budget. The setting is meant for earlier models and is deprecated: it works on Claude Opus 4.6 and Claude Sonnet 4.6, and is rejected by Claude 4.7 and later. Its name is extended thinking, and its replacement is adaptive thinking, which controls depth with `output_config.effort`.